**`adaptive` thinking on Claude Sonnet 5.6**

`adaptive` is a value of the `thinking.type` parameter in Anthropic's Messages API. When a request uses it, Claude decides how much to reason before it answers. In its changelog of December 21, 2026, Anthropic advises developers whose apps set `thinking.type` to `between_tools` to set it to `adaptive` instead, and to make that edit before they switch to Claude Sonnet 5.6. The older setting returns a 400 error on Sonnet 5.6, where thinking can't be turned off.